Claude Managed Agents sessions are among the features that a Claude Platform workspace refuses once Enterprise Frontier Safeguards (EFS) is on. No new session can be created there. Sessions that existed before EFS was enabled are affected too, because they stop accepting new messages. New Managed Agents sessions are only one example, and an EFS workspace refuses some other features as well.